A product name in a request is not treated as enough to decide how a Zoom integration should be built. Claude's Zoom plugin, a partner-built plugin in the GitHub repository anthropics/knowledge-work-plugins, instead has Claude identify the job the user needs done, send the request to the matching implementation skill, and hold back product-specific Zoom references until the route has been settled. These instructions come from the plugin's entry skill, `start`.